# Troubleshooting: A Claude Coding Agent Leaves Too Many Files in the Repository

**Symptom.** After an agentic coding session, the working tree holds files that nobody asked for.

**First, sort the files.** Two different behaviors produce this result, and each has its own fix.

**Cause 1: scratch files.** Claude's latest models (current models include Claude 4.6 and later and Claude Haiku 4.5) sometimes create new files for testing and iteration. Python scripts are especially common. Claude treats them as a "temporary scratchpad" before it saves the final output. This habit can improve results, particularly in agentic coding, so the remedy is to have the files removed afterward:

```text
If you create any temporary new files, scripts, or helper files for iteration, clean up
these files by removing them at the end of the task.
```

**Cause 2: overengineering.** Claude Opus 4.5 and Claude Opus 4.6 tend to build more than was requested. Extra files are one sign, and unnecessary abstractions and unrequested flexibility are others. Specific guidance that keeps solutions minimal is the fix. Anthropic's sample prompt opens with these sentences:

```text
Avoid over-engineering. Only make changes that are directly requested or clearly
necessary. Keep solutions simple and focused:
```

If the surplus files are helper modules or utilities, the abstraction rule from the same sample applies most directly:

```text
- Abstractions: Don't create helpers, utilities, or abstractions for one-time
operations. Don't design for hypothetical future requirements. The right amount of
complexity is the minimum needed for the current task.
```

A companion rule limits defensive code. It tells Claude to skip error handling, fallbacks and validation for impossible scenarios, to trust internal code and framework guarantees, and to validate only at system boundaries such as user input and external APIs.